Jonas looks after observability at an e-commerce company. Telemetry from a few developers' terminals arrives without the headers he expects, though the data itself keeps coming.

His company manages Claude Code in the terminal from the Enterprise Admin Console and supplies those headers with the **OTLP headers helper script** on the **Telemetry & updates** page. When that script doesn't run, Claude Code doesn't stop sending telemetry; it sends it without the script's headers.

Claude Code checks the script before running it: on macOS and Linux the developer's account must be unable to change it, its interpreter, files named in arguments, or the folders above them, and on Windows it must be under `C:\Program Files`. Jonas asks an affected developer to run `/status` in Claude Code to see why it didn't run.